**Our log parser for the Claude Code self-hosted runner matches `retryable=false:`. I suspect upgrading to 2.1.318 means I need to change it. Correct?**

Correct. Claude Code 2.1.318 changed the orchestrator's log lines, and the changelog says to update scripts that match `retryable=true:` or `retryable=false:`. The `nack session=…` line now ends its fields with `reason=…`, placed after `retryable=…`.

The `ok session=…` line changed as well. It used to print only at debug level and on stderr. It now prints at every log level on stdout, with `reason=…` following `jti=…`. If your parser reads `ok` lines from stderr, note that they have moved streams.